A pub-quiz generator marks a job as failed only when its event stream closes. Some jobs produce no questions and never fail; they either sit waiting for a tool answer or stay busy in silence.

Claude Managed Agents sessions with async tools need two checks. Read `session.error` events, and check whether `stop_details.type` is `refusal` on every idle, including one with `requires_action`. For each stream `event` in Python:

```python
if event.type == "session.error":
    print(f"Session error: {event.error.message}")
elif event.type == "session.status_idle":
    if event.stop_details and event.stop_details.type == "refusal":
        print("Stopped early: refusal")
```

Keep reading after an error, because the agent's scripts can stay open.

Only an idle reports a refusal, and that idle might never come. A `running` session that has gone quiet can need a `user.message` or a `user.interrupt`, so the silent jobs call for one of those.